**Worked example: picking up a background session in Claude Code 2.1.285**

Priya works through her company's Claude apps gateway and has a Claude Code session running in the background. She wants to give it another instruction, so she passes the session ID and a prompt:

```
claude --resume <id> "now update the tests"
```

The background session opens and takes her text as its next turn. Claude Code 2.1.285 (September 29, 2026) introduced this behavior; before it, `/resume` and `claude --resume` refused a session that was running in the background.

Two of her MCP (Model Context Protocol) servers failed to connect and a third needs authentication. In the interactive terminal she types `/mcp reconnect all`, added in 2.1.284 (September 28, 2026), and all three are retried in one go.

Next she types `/recap` in the terminal, where it runs normally. Relaying it from her own chat thread would have produced only a short notice, because 2.1.284 changed `/recap` to decline when it arrived from a chat thread, a routine or a webhook. The Claude apps, Remote Control, `-p` and SDK hosts kept working like the terminal.

Finally she opens `/usage` and reads "$271.40 / $500.00 spent this month". Version 2.1.284 added those dollar amounts to `/usage` and the status line, and she sees them because her gateway runs that version or later. The same release put `used_usd`, `limit_usd` and `period` into the status line's `rate_limits.spend_limit`.